**Q: Zoom tracking fields are under the Meeting APIs, so I assumed their scopes start with `meeting:` and come in a plain version. True?**

Neither part holds. In the granular OAuth scopes reference of the partner-built Zoom plugin (anthropics/knowledge-work-plugins), the Tracking Field endpoints use the prefix `tracking_field:`, and they are listed only with `:admin` and `:master` scopes. The base names are:

- Get: `tracking_field:read:tracking_field`
- List: `tracking_field:read:list_tracking_fields`
- Create: `tracking_field:write:tracking_field`
- Update: `tracking_field:update:tracking_field`
- Delete: `tracking_field:delete:tracking_field`

Each one must be written with a suffix to match the reference. Creating a tracking field, for example, appears as `tracking_field:write:tracking_field:admin` or `tracking_field:write:tracking_field:master`.